**Q: Our Azure Key Vault sits behind a private endpoint. Can Claude's customer-managed key feature reach it that way, or is there another way to restrict traffic?**

Private endpoints aren't supported for Claude customer-managed encryption keys (CMEK), so the vault's `publicNetworkAccess` must be `"Enabled"`. You can still restrict traffic by IP address. The `networkAcls.defaultAction` property may be `"Allow"`, or it may be `"Deny"` as long as Anthropic's outbound IP addresses appear in `ipRules`.

This command shows the three values:

```bash
az keyvault show --name <your-vault-name> \
  --query "{pub:properties.publicNetworkAccess, net:properties.networkAcls.defaultAction, ipRules:properties.networkAcls.ipRules}"
```

If `net` is `"Deny"`, run your own `az keyvault key` commands, such as the one that creates the key, from an address the vault allows.